`client.beta.dreams.create` in the Python SDK starts a Claude Managed Agents dream, an asynchronous job (research preview on the Claude API) that reorganizes a memory store using past sessions. It takes `inputs`, holding a `memory_store` entry and a `sessions` entry, a `model` that runs the pipeline, and optional `instructions`. Here `store_id`, `session_a` and `session_b` are IDs of existing resources:

```python
dream = client.beta.dreams.create(
    inputs=[
        {"type": "memory_store", "memory_store_id": store_id},
        {"type": "sessions", "session_ids": [session_a, session_b]},
    ],
    model="claude-opus-5-6",
    instructions="Focus on coding-style preferences; ignore one-off debugging notes.",
)
print(dream.id)  # drm_01...
```